One value is left over. The developer of a bike-courier dispatch agent has placed the Slack access token, refresh token and client ID, and is about to drop his Slack app's secret in right beside the client ID.

In a Claude Managed Agents vault credential of type `mcp_oauth`, an OAuth login stored for an MCP server, the secret sits one level deeper. It goes in `token_endpoint_auth`, a small array inside the `refresh` block that has its own `type`, here `client_secret_post`, and the `client_secret` value.

```php
'refresh' => [
    'token_endpoint' => 'https://slack.com/api/oauth.v2.access',
    'client_id' => '1234567890.0987654321',
    'scope' => 'channels:read chat:write',
    'refresh_token' => 'xoxe-1-...',
    'token_endpoint_auth' => [
        'type' => 'client_secret_post',
        'client_secret' => 'abc123...',
    ],
],
```

This `refresh` block is a key of the `auth` array passed to `$client->beta->vaults->credentials->create` in the PHP SDK.